A tracker spreadsheet that should look designed, and not like a filled-out Excel template, can be described that way in the request. Typography and color are open to direction, and so are functional features: headers that stay frozen, columns that sort, cells coded by color, distinct sections and formulas that work. All of these can be written into the prompt when asking Claude to create the spreadsheet.